**A customer's whole team uses Claude Enterprise, and none of them get through our Claude sign-in. Did we misconfigure something?**

Possibly not. Signing in with Claude (a Beta Service) isn't available to every person with a Claude account, because some people can't approve any sign-in request. One example may fit your customer: a person can't approve when they belong only to Claude Enterprise organizations and one of those organizations has verified their email domain. Both conditions are part of that example, and it isn't necessarily the only case.

Look at what your redirect receives. `access_denied` means that the person declined or can't approve the request. Tell them that the sign-in didn't complete, don't assume that they declined, and offer a different way to log in.